**Asking Claude to write an assistant for a workflow**

A Claude Code user who wants an isolated assistant suited to a specific workflow, for example reviewing code, can ask Claude to write it. The request produces an assistant that takes delegated tasks, works on them separately from the main context window, and reports back with a summary. In Claude Code, an assistant made this way is a custom subagent.